**When does consulting a second Claude model need a follow-up request?**

Only when the turn pauses in the middle of the call. In that case your application resumes the turn with another request. Otherwise one `/v1/messages` request covers everything: the executor model starts the task and asks for guidance, Anthropic runs the stronger model server-side in its own inference pass, and the executor finishes with the advice in hand. This behavior belongs to the advisor tool, a beta feature of the Claude API.